A chat interface that renders every block of an assistant response could expose text never meant for the person using it. On a long conversation with the Claude Messages API's automatic summarization enabled, one block may be a summary of earlier context, and confidential values can be present there even if the summarization prompt said to drop them. The block to hide from end users has the type `compaction` and comes from threshold compaction, the beta feature enabled by the `compact_20260112` edit.